**A conversation about caching a research agent on the Claude API**

*Junior engineer:* Our agent loop resends a large system prompt and a growing history. Is the top-level `cache_control` field enough? That's automatic caching, where the API picks the breakpoint.

*Senior engineer:* Use it for the history, provided our platform supports it. I'd add one explicit marker on the last block of the static system prefix. The expensive shared part then has a guaranteed read point, and nothing that happens later in `messages` can take it away.

*Junior:* Does that use up our breakpoints?

*Senior:* A request has 4 slots. The marker takes one and the automatic breakpoint takes another.

*Junior:* Side tasks can leave 20 minutes between requests, so I want the 1-hour lifetime. The top-level field accepts `ttl: "1h"` in place of its 5-minute default.

*Senior:* Put it on the marker as well, because that also defaults to 5 minutes. Longer TTLs must come first, and a 1-hour automatic entry behind a 5-minute marker violates that order. The opposite mix, a 1-hour marker with a 5-minute tail, is fine. Our JSON body would carry this:

```json
{
  "cache_control": {"type": "ephemeral", "ttl": "1h"},
  "system": [
    {"type": "text", "text": "<agent instructions>", "cache_control": {"type": "ephemeral", "ttl": "1h"}}
  ]
}
```

*Junior:* Can the history still miss the cache?

*Senior:* Yes, if one turn appends more than 20 positions. The cache looks for the previous entry within a 20-block lookback window and can miss it, so such turns need explicit breakpoints. Count carefully, though. Consecutive `tool_use` blocks collapse to a single position, and a run of `tool_result` blocks does the same.